The RainFocus connector for Claude lists seven data dump tools, meaning tools with `DataDump` in the name:

```
get_entityDataDump_attendee
get_entityDataDump_exhibitor
get_entityDataDump_session
get_boothDataDump
get_scheduleDataDump
get_interestDataDump
get_exhibitorInterestDataDump
```

Apart from these and the tools ending in `_load`, its Claude marketplace listing shows five more `get_` tools:

```
get_attribute_search
get_meetingProgram
get_rooms
get_sessionAttendance
get_session_attendance
```

The connector gives Claude access to data from RainFocus-powered events.